**Same policy block, different phrasing**

Claude Code words an organization's plugin block in more than one way, and each version is a matter for the administrator who controls the managed settings. A blocked dependency can be reported as `Can't install "<name>": dependency "<dep>" is blocked by your organization's policy`. A block can also be reported as `Plugin "<name>" is blocked by your organization's policy and can't be installed`. These two forms appear when installing from the interactive `/plugin` panel.